**Confirm the roles yourself before reselecting a bucket**

Whether Anthropic can write to your Amazon S3 bucket isn't something a successful workspace save always tells you. After its IAM roles have been removed, the bucket shouldn't be chosen for any workspace while they're still missing. The gap exists in Enterprise Frontier Safeguards (EFS), a beta feature, for setups with fixed role names and for Claude Platform on AWS. In those cases Anthropic accepts the save unchecked when the bucket's status is **Draining**, meaning previously used but now detached from all workspaces.